**Our fallback logic adds a "running on backup model" banner to `system` and leaves it there. Any risk?**

Yes. Under preserved thinking on the Claude API, a model switch alone never fails the prefix check, but it gives no permission to re-render `system` or `tools`. A banner that persists into later requests on the model that minted the `thinking` blocks is a prefix break, triggered by the switch.

A fixed prompt per model can break too, when one model that runs the check reads blocks from another that runs it. As observed on 2026-12-16 in `"error"` mode, Claude Sonnet 5.5 to Claude Opus 5.5 with separate prompts returned a 400 on the switch.

Only three boundaries are declared: a new conversation, a user-invoked reset, and a request after compaction that sends no thinking blocks.